Building an agent that produces slide decks, scoring it, and revising its prompt in response to the failures is the sequence that Anthropic's listing lays out for one 45-minute exercise. The deck generator is a Managed Agent that attendees wire up themselves, and the scoring is done against SlidesBench. Whatever fails in that scoring determines how the prompt gets changed. This exercise is the San Francisco session on eval-driven agent development at Code with Claude.